`dispatcher/hook.sh` is the deciding half of per-session dispatch in the openshell-policy reference (`anthropics/claude-quickstarts`), which sandboxes Claude Managed Agents sessions with NVIDIA OpenShell. It looks up the session's profile, meaning the settings for a kind of agent, in the operator's environment map. It reads the agent's id and version from the session, using the session's own token. The hook refuses a session that a stop (the operator's kill switch) covers, and it refuses an agent the profile does not admit. The other half, `../openshell/on-work.sh`, owns the sandbox lifecycle and the token handoff. There is one run per session at a time.